**Q: Why does the MCP Inspector label one `-32602` error "Unknown Tool" and another "Invalid Parameters"? Same code.**

The two cases share that JSON-RPC code, so the Inspector reads the error message to tell them apart. When a `tools/call` is rejected with `-32602`, you get one of two distinct error panels:

- **Unknown Tool** appears when the message names a tool that the server does not list.
- **Invalid Parameters** appears for any other `-32602`.

This holds on either protocol era, legacy (before the 2026-07-28 revision) or modern. Only `-32602` gets these panels; a tool call rejected with any other error code renders there as a generic failure.